Writing to a sibling organization's plugins is outside what a Claude Enterprise Plugins API key can do, because a `write:plugins` key acts only on the organization it was created in, and the same limit applies to reads with `read:plugins`. Reading across organizations that are linked under one parent is possible, as long as each target has access to the API. It takes a key created for all linked organizations that carries `read:org_audit` or `read:compliance_org_data`.